A cloud architect at a game studio is updating the team's systems diagram. She has drawn the Claude model as a box inside the studio's own Azure tenant, because the Microsoft Foundry deployment behind Claude Desktop on 3P (third-party) uses the Hosted on Azure option.

The box belongs elsewhere. A Claude deployment hosted on Azure runs inference in an Anthropic-operated service on Azure infrastructure, not in the customer's Azure tenant. Anthropic processes prompts and completions on Azure infrastructure and stores retained content there, and retained content includes content flagged by Anthropic's safety systems for Anthropic to review.

Her diagram also needs a second destination. Operational data that contains no prompts or completions is stored on Anthropic's systems outside Azure. Safety classifier scores, identifiers, and usage and billing data are examples of it.